A support ticket's first priority rating can become too low as circumstances change. The problem may grow to more users, more data or new symptoms, or an existing workaround may stop working. Several customers may report the same issue, one may explicitly escalate or mention executive involvement, or the wait may exceed what the service-level agreement (SLA) allows. Any of these five events should raise the priority automatically, according to the instructions that the ticket-triage skill in Anthropic's customer-support plugin gives Claude.